**Q: I'm curious what an agent actually does step by step when it resumes from saved notes. Does it make a new notes file every session?**

It didn't in the Claude Cookbook context engineering tutorial (March 20, 2026), which used the Claude API's memory tool. The follow-up session had notes on four of eight organisms. It first ran `view` on `/memories`, then ran `view` on the notes file it found, `aging_model_organisms_comparison.md`, which returned roughly 2,700 tokens.

Next it read only the four reviews the notes didn't cover: Drosophila, zebrafish, naked mole-rat and rhesus macaque. To save its progress, it edited the existing notes file with the `str_replace` command rather than creating another file. The session finished in 6 turns. That describes one run, and results depend on the quality of the earlier notes.